`/diff` is the Claude Code command for looking over the changes in your working tree without leaving Claude Code. It shows the edits Claude has made so far together with anything else you haven't committed. The active renderer determines what opens. Fullscreen rendering opens the diff panel beside the conversation, and the panel stays open and updates while you keep working. The classic renderer opens the diff dialog above the prompt, which you close when you're done reading.